**How to set up Link in Claude Duet and approve a purchase**

Link is Stripe's digital wallet, and Claude Duet can use it to pay for purchases that you approve. These steps describe the beta feature as it was announced on October 21, 2026.

**Check eligibility first**

Confirm that you are on a Pro, Max, or Ultra plan, since those are the plans on which Link in Claude Duet is available. The feature is offered in the US, and you need a US payment method to use it.

**Connect the wallet**

1. In Claude Duet, select the Plugins icon.
2. Select Payments.
3. Select Link.

Connecting Link through this path is how you get started.

**Make a purchase**

1. Ask Claude Duet for the thing you want to buy.
2. Let Claude Duet find the item. It then asks you to approve the purchase.
3. Approve the amount in one of two places: the Link mobile app, or app.link.com.
4. Once your approval is given, Claude Duet pays with a one-time card limited to that amount.

**Keep the two locations apart**

Setup and approval happen in different places. You start the connection inside Claude Duet, under Plugins, then Payments, then Link. You approve the amount in Link's own mobile app or at app.link.com, and the amount you approve there is the limit on the one-time card that Claude Duet uses.